An office manager at a catering company looks at a list of input boxes pulled from a supplier's order form and finds a name like "Checkbox12". The name says nothing about what the box is for, and someone has to see the page to find out.

The pdf skill in Anthropic's anthropics/skills repository handles this by turning the PDF into pictures. Its FORMS.md file tells Claude to run this script from the directory where FORMS.md sits:

```
python scripts/convert_pdf_to_images.py <file.pdf> <output_directory>
```

The script converts the PDF to PNG images, one image for each page, so a three-page order form gives three PNGs. The first argument is the PDF and the second is the output directory. Claude is then told to analyze the images to determine the purpose of each form field, converting the fields' bounding boxes from PDF coordinates to image coordinates.